Once a draft note is final, Claude can ask your application to give it a new name. Provided nothing occupies the target path and the source is not the `/memories` root itself, the application moves it and answers `Successfully renamed /memories/draft.txt to /memories/final.txt`. Folders move the same way as files. An occupied destination is never overwritten, and a request naming the root as the source gets refused. The request shown here is the `rename` command of the Claude API memory tool:

```json
{"command": "rename", "old_path": "/memories/draft.txt", "new_path": "/memories/final.txt"}
```